When one Claude Code plugin pins another through a version constraint, the pinned plugin still receives automatic updates as of version 2.1.119, moving to the highest satisfying git tag. Release 2.1.119 also carried a security fix for blocking plugin marketplaces. Entries that use `hostPattern` or `pathPattern` are now enforced correctly in `blockedMarketplaces`.